**What has to be done before staff can connect their work Microsoft 365 accounts to Claude? Short checklist, please.**

There are two prerequisites for the Microsoft 365 connector and one optional extra:

1. **Team and Enterprise plans only:** a Claude organization owner enables the connector for the organization.
2. **Every tenant, whatever the Claude plan:** a Microsoft Entra Global Administrator grants a one-time consent that authorizes the integration for the tenant. Nobody with a work or school account can connect until this is done.
3. **Optional:** enable write tools, which let Claude do things such as send email or update files for a member. A Microsoft Entra administrator consents to the updated permission set, and the tools are enabled for the organization.

Members then connect Microsoft 365 to their own Claude accounts.